# Flashcards: memory stores on self-hosted workers

All cards refer to Claude Managed Agents sessions in self-hosted sandboxes. The worker is the process you run that downloads each memory store into the sandbox and syncs it. A conflict is a memory changed in both the store and the sandbox since the previous sync.

**Front:** On which models is this feature out of beta?
**Back:** None. It is in beta for all models, through the Managed Agents API on the Claude API, and needs the `managed-agents-2026-04-01` beta header.

**Front:** Which tools honor `access: "read_only"` on local files?
**Back:** `write` and `edit`. A `bash` command, or a custom tool or MCP server you serve from the sandbox, is not blocked locally, though nothing it changes gets into the store.

**Front:** With `access: "read_write"`, one side deletes a memory and the other changes it. What survives?
**Back:** The changed content, in both directions. The agent's deleted file returns with the store's new version, and a memory deleted from the store is rebuilt from the agent's edited file.

**Front:** When does a deletion made in a `read_write` store get undone?
**Back:** When the sandbox altered its file for that memory since the previous sync. The worker then creates the memory again.

**Front:** How does an agent learn that a conflict cost it an edit or a deletion?
**Back:** It does not. Search the worker's log, where a warning is the single sign.

**Front:** Is zero data retention (ZDR) available?
**Back:** No, except for self-hosted Managed Agents under Legacy ZDR.

**Front:** When does a session transcript go away?
**Back:** When you delete it. Sessions are stateful resources.